**Getting a newcomer's Telegram ID after lockdown**

Once a Telegram bot for Claude Code has been locked to `allowlist`, admitting another person depends on obtaining their ID. One route, according to the `/telegram:configure` skill in the Telegram plugin of Anthropic's claude-plugins-official repository, is a short return to pairing: run `/telegram:access policy pairing`, let the newcomer send the bot a DM, pair them, and restore the locked policy. The other route has the newcomer look up their numeric ID and pass it to the user. They can find that number by messaging @userinfobot.